Claude Desktop users served by a Claude apps gateway can choose a 1M context window from the model picker, provided the gateway server runs Claude Code v2.1.284 or later. Listed models capable of that window get the choice; the Fable models, Claude Sonnet 4.6 and later, and Claude Opus 4.6 and later are among them. Entries that name no Claude model, or that any serving upstream maps to a model lacking 1M support, are left out. Selecting the option uses the model's `[1m]` variant.